**Q: New Organization settings menu in Claude: where's Back to app, and where are my personal settings?**

Back to app is at the bottom of the menu, and personal settings are in the profile menu. Both placements belong to the new Organization settings menu that Anthropic announced in the Claude changelog on Dec 10, 2026, which was then rolling out on Team and Enterprise plans. Anthropic describes Back to app as having moved to the bottom. The top of the page holds search and a notifications bell, and the menu's pages are grouped into collapsible sections.